Kwame builds dashboards for an agricultural technology firm. After his tool edits a Claude API key, he wants to refresh that key's row on screen, and he needs to know what data the edit call hands back.

Update API Key, the beta Claude API endpoint `POST /v1/organizations/api_keys/{api_key_id}`, returns a `BetaAPIKey` object, which describes the key. The example 200 response has these fields: `id`, `created_at`, `created_by`, `expires_at`, `key_type`, `name`, `partial_key_hint`, `principal`, `scope`, `status` and `type`, the last with the value `"api_key"`. An excerpt:

```json
{
  "id": "apikey_01BcDeFgHjKmNpQrStUvWxYz",
  "name": "Developer Key",
  "status": "active",
  "type": "api_key"
}
```

Kwame can fill his row from `name`, `status`, `created_at` and `expires_at` in that same response.